The failure-mode list under rule R4 of the `k12-lesson-differentiation` skill's math reference, published by Anthropic, describes supports that Claude should not give below-level students. Keyword strategies head the list, and three more follow. The first is algorithm pre-teaching before conceptual understanding. The second is a pre-filled template that leaves only the answer blank. The third is a multiple-choice item used when the original task requires open production, meaning students were supposed to generate the response themselves.